**Powerful tools: five of the eight built-ins, plus some others**

`bash`, `write`, `edit`, `web_fetch` and `web_search` are the built-in tools that Claude Managed Agents (beta) classes as powerful. The remaining built-ins, `read`, `glob` and `grep`, read files in the sandbox and are left off that list. The class extends past the built-in toolset: an MCP tool or custom tool is powerful when it writes or sends data, and so is any tool that uses a credential. The label matters for agents that read text from outside your team, since that text can ask the agent to use one of these tools.